Structured outputs, the Claude API feature that has Claude return values in a schema, can act as an output-limiting guardrail for a non-promptable offering (one whose limits the product enforces). Claude returns values such as product IDs, and your code looks those values up. What goes back to the end customer is then your own data rather than free text that Claude wrote.